The Claude Agent SDK and Claude Code are treated differently by the API credits included with Claude Max, Ultra, and Team plans. Agent SDK usage is covered, while Claude Code usage is not. Extra usage in the Claude apps falls outside coverage too. Receiving the credits has no effect on the plan's usage limits in Claude or in Claude Code, which remain what they were.